Not every HTTP status has a dedicated exception class in the Claude SDKs; 402, the status for a billing or payment issue, is one that does not. The technique is to catch a broader class and compare the number. In TypeScript, with `sendRequest` as your own function:

```typescript
try {
  await sendRequest();
} catch (err) {
  if (err instanceof Anthropic.APIError && err.status === 402) {
    // billing issue
  } else throw err;
}
```

C# code catches `Anthropic4xxException` and compares `StatusCode`, while Python code catches `APIStatusError` and compares `status_code`.